**The truncated request in "Sampling responses from Claude beyond the max tokens limit"**

The Claude Cookbook notebook "Sampling responses from Claude beyond the max tokens limit", published May 8, 2024, opens with a request designed to exceed its output limit. It uses the legacy model `claude-haiku-4-5` (Claude Haiku 4.5), sets `max_tokens=4096`, and asks for five stories of at least 1000 words each. The response came back with `stop_reason` equal to `max_tokens`, and the text cut out in the middle of the fifth story. The notebook's Python check and its output were:

```python
print(message.stop_reason)
# max_tokens
```